Kwame runs the tech for an engineering conference and wants picture files of each slide a remote speaker shows. His app already packs every incoming frame into one buffer, but he still has to turn it into a normal color image on disk.

The Zoom plugin's Windows example (anthropics/knowledge-work-plugins) finishes this job with OpenCV. Screen share frames from the Zoom Meeting SDK are I420, a YUV format, and the example reads their size from `GetStreamWidth()` and `GetStreamHeight()`. Once the Y, U and V planes are copied into `yuvFrame`, `cv::cvtColor` with `cv::COLOR_YUV2BGR_I420` converts the frame to BGR, and `cv::imwrite` saves it.

```cpp
int width = data->GetStreamWidth();
int height = data->GetStreamHeight();
// yuvFrame holds the assembled I420 planes
cv::Mat bgrFrame;
cv::cvtColor(yuvFrame, bgrFrame, cv::COLOR_YUV2BGR_I420);
cv::imwrite(filename, bgrFrame);
```